A candidate who reaches the end of a job posting should find a single clear sentence pointing to a link or an email address, with no hoops to jump through. Anthropic's Small Business plugin gives Claude that rule for closing a post. It appears in the job-post-builder skill's Job Post Structure Guide as the final recommended part, titled How to Apply.